**Which fields go on a finished browser download? I figured I should always include the file's location on disk.**

The location is conditional. In the Claude Messages API, a `download_completed` entry in a `browser_state` block's `state_changes` has `download_id` and `url`, plus two optional fields. `size_bytes` gives the size of the completed download, with a minimum of 0. `path` says where the executor saved the file on its own filesystem, and it is included only when another tool in the same environment can read the file at that path. If no other tool can, leave `path` out.

```json
{
  "type": "download_completed",
  "download_id": "dl-1",
  "url": "https://cdn.example.com/report.pdf",
  "path": "/tmp/report.pdf",
  "size_bytes": 48213
}
```